**Writing the shortest Claude Code plugin manifest**

To give a Claude Code plugin the smallest manifest possible, an author writes one JSON key in `.claude-plugin/plugin.json` and leaves out version, description and author, which can be added later as metadata. The result for a plugin called hello-world is `{ "name": "hello-world" }`. The plugin-structure skill's example `minimal-plugin.md`, in Anthropic's plugin-dev plugin, lists this among its key points as "Minimal manifest: Only the required `name` field." The one key that must be present is `name`.